**What should I verify before shipping code that changes Claude models partway through a conversation with thinking on?**

Start with the pair of models. Under preserved thinking, a model reads only some other models' thinking blocks, and capability is no guide: even a move to a more capable model can drop the reasoning. Direction matters too. Claude Fable 5.1 reads Claude Opus 5.5's blocks, while Claude Opus 5.5 can't read Claude Fable 5.1's. Next, look at the thinking setting in your request. The two failures behave differently: unreadable blocks are dropped without an error, but a thinking type that the new model doesn't accept makes the Claude API return a 400 error.